**Where beta headers for Models requests went in TypeScript and Go**

Teams running both TypeScript and Go against the Claude API lose the same member in each language on API version `2026-10-21`. TypeScript's `Anthropic.ModelListParams` and `Anthropic.ModelRetrieveParams` drop `betas`; Go's `ModelListParams` and `ModelGetParams` drop `Betas`.

```typescript
// Before
const page = await client.models.list({ betas: [beta] });

// After
const page = await client.beta.models.list({ betas: [beta] });
```

```go
// Before
page, err := client.Models.List(ctx, anthropic.ModelListParams{
	Betas: []anthropic.AnthropicBeta{beta},
})

// After
page, err := client.Beta.Models.List(ctx, anthropic.BetaModelListParams{
	Betas: []anthropic.AnthropicBeta{beta},
})
```

Go needs the differently named struct, `anthropic.BetaModelListParams`, as well as the new method path.